`not_captured` will not appear when a customer-managed encryption key stops working, so do not watch for it as a key-failure signal in the Compliance API. The messages endpoint for local sessions (sessions run on users' machines) returns the ordinary "Captured content is temporarily unavailable. Try again shortly." 503 instead, worded exactly as it is for a short-lived outage. No separate message names the key. The single indication that the key is at fault is that this 503 recurs again and again for the organization that uses it.